Nobody has touched the model setting in a sheet-music cataloguing tool for a long while. It still names `claude-haiku-4-5-20251001`, and a retry loop resends the request whenever the composer field goes missing. The maintainer wonders whether schema-shaped replies require an upgrade first.

They do not, because structured outputs, which make Claude's responses follow a specified schema, are supported on six Claude 4-series models:

- `claude-opus-4-8`
- `claude-opus-4-7`
- `claude-opus-4-6`
- `claude-opus-4-5-20251101`
- `claude-sonnet-4-6`
- `claude-haiku-4-5-20251001`

The tool's model is on that list, so the maintainer can keep it and use JSON outputs to set the format of the reply. Separate structured outputs guidance exists for Claude 5.5 and earlier models, and it is worth consulting first. One difference affects error handling: a response might fail to match the schema in rare cases, and the stop reason that can flag this is described for models later than Claude 5.5.